Meeting recap products cross into the promptable class on Claude Platform once end customers can get open-ended output. Any one of three features does it: tailoring the instructions in their own words, prompting edits to the recap, or opening a chat. A meeting recap is a Claude-based offering that summarizes a meeting the end customer held. It sits in the other class, non-promptable, if only the developer writes the instructions and end customers can't add to or change them.